**How should I approach a big, complicated feature in Claude Code?**

*I'm new to this and don't want it charging ahead in the wrong direction.*

Try the planning-first workflow, a three-step approach that works well for complex features:

1. **Feed in context.** Find the files relevant to your feature and ask Claude to read them.
2. **Get a plan.** Describe what you want built and have Claude plan a solution, specifically asking it not to write code yet.
3. **Implement.** Once the plan is solid, ask Claude to write the code.

The instruction in step 2 is what addresses your worry, since it keeps Claude planning until you have a solid plan in hand. In step 3, Claude builds on the context and planning it already completed.